**Decision guide: what will this change do to my `anthropic_skill`?**

The `anthropic_skill` resource in the Anthropic Terraform provider (public beta) manages a Claude skill, a directory of files with `SKILL.md` at its root. A change leads either to a new version of the same skill or to a replacement. The difference matters because replacing a skill, like destroying it, deletes every version that has been published.

| Event | Result |
|---|---|
| You change a file | A new version is published |
| You change the `name` in `SKILL.md`, together with its directory | The skill is replaced |
| You change `display_name` | The skill is replaced |
| You destroy the resource | The skill and all its published versions are deleted |
| Someone publishes a version outside Terraform | The next apply publishes your files again |

**If you are changing a file's contents,** expect a new version.

**If you want a different label,** remember that `display_name` is not edited in place. This single-line label, limited to 255 characters and defaulting to the `name` in `SKILL.md`, forces a replacement when it changes.

**If the change destroys or replaces the skill,** Terraform refuses while the Boolean argument `deletion_protection` is `true`, which is its default. The procedure takes two applies. Set `deletion_protection` to `false` and apply that change first, then make the destroying or replacing change.

**If a colleague published a version outside Terraform,** the files in your Terraform configuration are published again at the next apply. Edits that should last therefore belong in the configuration.